# Architecture Decision Record: Library or Hand-Written HMAC for Inference Hooks

**Context.** Our Claude Enterprise organization is adopting Inference hooks. We must operate an AI security server, which is a long-running HTTPS service and not a one-shot request. Anthropic signs its calls to that server according to the Standard Webhooks specification, sending a delivery ID in `webhook-id`, the signing time in `webhook-timestamp` and one or more signatures in `webhook-signature`.

**Options.**

1. Adopt a verification library. The Standard Webhooks project publishes them for most languages.
2. Use standard-library HMAC. Python needs only `base64`, `hashlib`, `hmac` and `time`.

Either option is valid.

**Decision.** The service is written in Python, so we take option 2 and add no dependency.

**Obligations we now own.**

*Key derivation.* We strip the `whsec_` prefix and decode the remainder with the standard base64 alphabet. URL-safe decoding is ruled out, as it yields the wrong key when `+` or `/` appears, which is the usual case.

```python
try:
    key = base64.b64decode(secret.removeprefix("whsec_"), validate=True)
except ValueError:
    return False
if not key:
    return False
```

An undecodable secret leads to a rejection instead of a crash. An empty key does too, since a forger could sign against it.

*Freshness.* With `TOLERANCE_SECONDS = 300`, we refuse a timestamp (Unix seconds, sent as a decimal string) that is more than 5 minutes early or late. Such a request was replayed, or our clock and the sender's disagree.

*Rotation.* Configuration holds two secrets during a switchover, and a match on either passes. The cutover is immediate, yet requests under the previous secret can arrive for roughly another minute, plus any in flight.